**Is turning effort down about the same quality hit on every model?**

No, the size of the hit varies widely. Anthropic's defect-search benchmark on Claude Managed Agents ran models alone at several effort levels, the setting that trades cost for quality.

Claude Opus 5.5 dropped from a mean F1 of 0.827 at `medium` to 0.489 at `low`, while cost per run fell from $200 to $38. Claude Fable 5.2 went all the way from `high` to `low` and lost only 4.3 points, for 37% less.

The step you take matters too. Opus 5.5 at `medium` scored just 2.3 points below its `high` result and cost 15% less, so its steep loss came in the move to `low`.